Partial reuse is what a Claude Messages API request gets when the cache holds an entry for the start of its prompt but not for all of it. If an earlier request stored blocks 1 through 10 and the new one has 15 blocks with `cache_control` on the last, fresh processing is limited to blocks 11 through 15. Block 15 then receives its own entry, ready for later requests. The mechanism in Claude prompt caching that walks back and finds the match at block 10 is the lookback.